**Q: Does the Brand Voice plugin just list banned phrases, or does it explain why?**

It explains why. In Tribe AI's Brand Voice plugin for Claude Cowork, the guideline-generation skill (in Anthropic's knowledge-work-plugins repository) follows a brand guidelines output template. Its "Language to Avoid" heading holds a numbered list of anti-patterns, and each entry has three parts: the phrase or pattern, the problem it causes, and a better alternative. The markdown looks like this:

```markdown
### Anti-Patterns
1. **"[Phrase/pattern]"** — Problem: [what happens], Better: "[alternative]"
```

"Language to Avoid" depends on conversation transcripts, so the template's usage notes say to leave it out when transcript data is unavailable.